**Worked example: a scheduled CA check on a Claude Enterprise MCP tunnel**

A platform team runs one Claude Enterprise MCP tunnel, which connects Anthropic to a proxy in the team's network. They already have Compliance API alerts, but alerts alone don't cover tunnel monitoring, so they also audit the tunnel's certificate authorities (CAs) after setup and on a schedule. A CA is what Anthropic checks the proxy's server certificate against.

**Inventory.** The team has two Helm installs sharing a Kubernetes cluster, one of them stopped. They also have a Docker Compose install on a Linux host, plus a second host added later. Every install belongs in the audit, whether stopped or sharing a cluster or host with another.

**Printing fingerprints.** For each Helm install, the engineer uses that install's own name and cluster context. For Docker Compose, she works from the install's own deployment directory. She expects no new fingerprint from the added host, since an added host uses the CA of its first host. The result is three distinct fingerprints.

**Comparing.** **Certificates** on the tunnel's page lists four CAs. Three match, and nobody recognizes the fourth.

**Resolving.** She works with an Owner through the procedure for revoking an unused certificate. It begins by ruling out an old CA that some install still serves. No install accounts for this one, and the Owner revokes it.

The work continues after revocation. A CA that stays unexplained after that check calls for the compromised-tunnel response too, whether or not the Owner has revoked it. Because the team now suspects a compromise, they notify their Anthropic account team, which is one of the organization's responsibilities.